The `first-run` skill of the computer-use-best-practices demo, found in Anthropic's claude-quickstarts repository, specifies what Claude does when `ANTHROPIC_API_KEY` is missing. Claude is to copy `.env.example` to `.env`, ask the user to open the new file in their own editor and paste the key there, and then wait until the user confirms. The skill tells Claude not to ask for the key to be pasted into chat and not to edit `.env` on the user's behalf.